Rafael builds a server for booking meeting rooms. Sometimes a call arrives that cannot be finished without more input from the application's side. So far he has returned an error saying "please provide more information" and hoped that the caller tries again.

The Model Context Protocol (MCP) specification, revision 2026-07-28, has a pattern for this case called Multi Round-Trip Requests. It applies when a server needs client input to complete a request, and the kinds of input are sampling, elicitation and roots. The server answers the request with an `InputRequiredResult`, and the client retries the request with the matching `inputResponses`.

Rafael replaces his error with an `InputRequiredResult` and handles the retried request when it arrives. He cannot send the client a request of his own, because MCP servers **MUST NOT** initiate JSON-RPC requests in this revision.